`workflow_run.error` followed by `workflow_run.status_ended` is the order of events when a dynamic workflow run in Claude Managed Agents (beta) ends with `result.type: "error"`. The first event carries the same error that the second then reports in `result.error`. A client keeps tracking the run after the error event and lets go of it only once `workflow_run.status_ended` has arrived.